A language-learning chat app refreshes a "today's streak" line inside old messages each time it resends a conversation to Claude Fable 5.1. In a long-standing Bedrock account this passes. In a Vertex project opened in September 2026 it returns a 400.

The behavior is called preserved thinking. On Claude Fable 5.1, editing earlier turns invalidates thinking blocks, and edited history might or might not get a 400. Enforcement scope is decided per model. On Bedrock and Vertex, the 400 applies to accounts and projects that first used Claude there on or after August 31, 2026. Earlier ones might or might not get it, so the old account's success guarantees nothing.

The dependable fix is to leave past turns untouched. An opt-in controls beta exists on the Claude API, Claude Platform on AWS, Bedrock and Vertex, while Foundry is unconfirmed.